**Q: My MCP server returns 400 over HTTP even though I set the version in the request body. What am I missing?**

Compare the body with the header. In Model Context Protocol (MCP) version 2026-07-28, each request carries the required `_meta` key `"io.modelcontextprotocol/protocolVersion"`, naming the protocol version used for that request. On the HTTP transport, this value MUST be the same as the `MCP-Protocol-Version` header. If it doesn't match, the server MUST answer with `400 Bad Request`. So a body that says `"2026-07-28"` needs a header with that same value.

An unsupported version is a separate case. If the server does not support the version you requested, it MUST return an `UnsupportedProtocolVersionError`.